**Q: Is there a visual way to look through an agent's memory files and see how they changed over time?**

The Console at platform.claude.com offers one. Open Memory Stores and select a store to browse its file tree and its edit timeline. A memory store is the persistent, filesystem-like store that a Claude Managed Agents agent reads from and writes to across sessions. In Anthropic's "Agents that remember" workshop from Code with Claude 2026, the store to select is `cwc-memory`, and this view is the Console route for the workshop's debugging step. The workshop then asks attendees whether anything is surprising about what Claude decided to write.